The agent toolset is where Claude Managed Agents takes web domain restrictions, a feature in beta for that API. The toolset has `configs` entries for its tools, and the `web_search` and `web_fetch` entries each accept `allowed_domains` (the only hosts the tool can reach) or `blocked_domains` (hosts it can never reach). These field names match the ones in the Messages API. What changes is the location: the Messages API sets them on the tool in the request.